**When the model tier is unknown**

An orchestrating session unsure of its own model should fall back to the Sonnet settings. One suggested way to find the tier is to have the model state its identity in its first reply and look for the strings `haiku`, `sonnet` or `opus` in what it returns; this is offered as a heuristic. Both the fallback and the check come from the tier-defaults file of math-olympiad, the competition-math skill with adversarial verification in Anthropic's anthropics/claude-plugins-official repository.